**One Anthropic key should cover all the backends in self-hosted Claude Managed Agents, right? I'm collecting secrets before we pick one.**

No. `ANTHROPIC_API_KEY` belongs to the default `anthropic` provider. Each other value of the `inference.provider` setting authenticates in its own way, so what you collect depends on where the model calls will go.

For Amazon Bedrock (`bedrock`), the server uses your AWS credential. Claude Models on Google Cloud (Google managed), selected with `vertex`, relies on Google Application Default Credentials. Microsoft Foundry (`foundry`) gives you a choice between a Foundry API key and Microsoft Entra ID. With `gateway`, meaning a model gateway that you run, you supply whichever key or token that gateway accepts.

None of these four requires a Claude API key on the server.